Two conditions govern who can take part in Anthropic's student leadership roles: being at least 18 years old and having authorization to work in the country where one studies. Location does not limit who may apply, since applications are open worldwide, although during the initial pilot period the Grad and PhD tracks may draw from fewer schools. These are the eligibility rules for the Claude campus programs.